**Memory activity in the event stream**

The event stream of a Claude Managed Agents session records the agent's reads and writes of a mounted memory store (beta), the persistent document collection that appears under `/mnt/memory/`. That activity arrives as ordinary `agent.tool_use` and `agent.tool_result` events, emitted for whichever tool touched the mount. Stores on Amazon Bedrock are reached through memory tools that the service runs, not through a sandbox mount.